Data residency on Claude Platform consists of two settings that work independently of each other. Inference geo decides where model inference runs; it is chosen per request with the `inference_geo` API parameter or set as a default for a workspace. Workspace geo decides where data is stored at rest and where endpoint processing happens, for example image transcoding and code execution. Workspace geo is a workspace-level setting, configured in the Claude Console.